Where should Zoom send a person after they approve an app? Hana, who builds sales tools for a recruiting agency, asks this while writing a flow in which each recruiter signs in and grants her app access to Zoom Phone.

That return address is the OAuth callback URL, and the Zoom Phone reference in the Zoom plugin for Claude stores it in the environment variable `ZOOM_REDIRECT_URI`. The variable is marked as required for user OAuth, the kind of flow Hana is building, in which individual users authorize the app.

The value is found in Zoom Marketplace, in the OAuth redirect/allow list. Hana looks up the callback URL there and puts it in her `.env` file, next to the two required credentials:

```
ZOOM_CLIENT_ID=
ZOOM_CLIENT_SECRET=
ZOOM_REDIRECT_URI=
```

With those three keys filled in, her configuration has every variable that the reference marks as required for a user OAuth integration.